**Refactoring log: one header-building function, moved to `anthropic` 1.x (Python)**

A reporting tool builds its per-job headers in one place. On 0.x of the `anthropic` Python SDK the code read:

```python
headers = {
    "X-Label": "nightly",
    "x-label": "finance",   # intended as a second line
    "X-Job-Id": job_id,     # bytes
    "X-Owner": "reports",
}
scoped = client.with_options(default_headers=headers)
```

**Entry 1: the label.** Version 1.x treats names that differ only in casing as one header and keeps the later entry, so `nightly` would be dropped. The rule is the same whether the duplicates arrive through `with_options(default_headers=...)`, `default_headers`, `extra_headers` or `ANTHROPIC_CUSTOM_HEADERS`. The author confirmed that both values were meant to be sent, so they became one comma-joined value.

**Entry 2: the job ID.** A `bytes` header value raises on 1.x. Calling `.decode()` resolves it.

**Entry 3: the owner.** No edit. Duplicate casings and `bytes` values are the only two header problems to fix, and other header code usually stays as written.

```python
headers = {
    "X-Label": "nightly,finance",
    "X-Job-Id": job_id.decode(),
    "X-Owner": "reports",
}
scoped = client.with_options(default_headers=headers)
```

**Entry 4: a note for future edits.** The merge includes headers that the SDK adds on its own. A later entry with the same name, however it is capitalised, replaces the SDK's value, and `omit` removes a header by the same case-insensitive match.

**Entry 5: checks.** `python -m compileall -q reports/` passed, as it must. The configured type checker ran next, followed by the test suite, which needs no credentials in this project.